**Q: One of our subagent prompts has a rule that must never be broken. My assumption is that, with Anthropic's single-agent-loop-kit, a rule like that shouldn't just live on as prompt text. Am I reading that correctly?**

Yes. The audit step (Step 0) of the single-agent-loop-kit skill says that prompt rules which are really hard limits belong in a tool, and its reason is that a tool is where they can be enforced. During the audit Claude does not move anything yet, because the code stays unchanged in that step. It notes each such rule under "Prompt notes" in the plan, `single-loop/PLAN.md`, for use in the fold step, when the subagent becomes a skill, tools, or both, in the main agent.